**`external_key_id` on Claude Platform on AWS**

On Claude Platform on AWS, `external_key_id`, the Workspace field for a customer-managed encryption key (CMEK), takes the key's ARN when the key is an AWS KMS key. The organization's own key must be a single-Region key located in the same Region as the Workspace. If that key sits outside the Workspace's AWS account, it can be attached only by updating an active Workspace. The parameter appears in the beta Create Workspace endpoint, `POST /v1/organizations/workspaces`.

```json
{
  "name": "Production",
  "external_key_id": "<AWS KMS key ARN>"
}
```